**Our team wrote a Skill directory with our own review workflow, and we'd like our backend's Claude API calls to use it. How does it get onto the platform?**

Upload it with the Skills API, which lives at the `/v1/skills` endpoints. That is the route for creating and uploading custom Agent Skills, meaning Skills you author yourself around a `SKILL.md` file, for use on the Claude API.

After the upload, your Skill is used exactly like a pre-built one such as `docx`. In a Messages API request you list its `type` and `skill_id` in `container.skills` and include the code execution tool, because Skills run in that tool's container. Other products take custom Skills differently: Claude Code reads them from local directories, and claude.ai accepts zip files.